**Q: I'm setting up a new Windows laptop. A coworker told me Claude Code won't run until I install Git for Windows. Still true?**

That advice is out of date. Claude Code 2.1.120 (April 28, 2026) dropped the requirement for Git for Windows, the package that provides Git Bash. From that version, when Git Bash is absent, Claude Code uses PowerShell as its shell tool, meaning the tool through which it runs commands.

A related change arrived a few days earlier. Version 2.1.119 (April 23, 2026) allowed PowerShell tool commands to be auto-approved in permission mode, which matched how Bash commands already behaved. Check your installed release with `claude --version`.